Not every word choice carries equal force in brand guidelines from Tribe AI's Brand Voice plugin for Claude Cowork. Prohibited words (Never-Use Terms) are listed with the reason for the ban, and discouraged ones (Avoid These Terms) with a reason and a substitute. Favored words (Preferred Terms) come with usage and an example, and required ones (Must-Use Terms) add the wording they replace. These four tiers make up the Terminology Guide in the plugin's guideline template.